**Q: I'm poking around the email agent in the anthropics/claude-agent-sdk-demos repo. There's supposed to be an example that pulls meeting details out of mail. Where does it live, and what makes it run?**

That is the Meeting Request Extractor, a TypeScript listener at `agent/custom_scripts/listeners/meeting-extractor.ts`. In this Claude Agent SDK demo, a listener is an event-driven script that exports a `config` object and an async `handler` function. Its configuration looks like this:

```typescript
export const config: ListenerConfig = {
  id: "meeting_extractor",
  name: "Meeting Request Extractor",
  description: "Extracts meeting details from emails and creates calendar events",
  enabled: true,
  event: "email_received"
};
```

The `event: "email_received"` line ties it to new mail, so the handler runs on each incoming email rather than on a schedule. `enabled: true` marks the listener as active.